**Model upstream credentials for Claude apps gateway**

Claude apps gateway forwards Claude Code inference to an upstream, which is the model provider behind it, and it needs access to one before setup begins. Any of these satisfies the prerequisite:

- Amazon Bedrock credentials
- Claude Platform on AWS credentials
- Google Cloud credentials
- a Microsoft Foundry resource
- an Anthropic API key

The gateway holds this credential, so developers sign in with corporate SSO and don't carry it themselves.